A developer at a commercial printing company knows two things about his Claude organization: it has zero data retention, and it stores its data outside the US. He wrote his error handler for a `503`, yet adding a plugin for Claude in Slack returns a `403`.

The Claude Tag API (beta, Claude Enterprise organizations only) ranks the restrictions on changing a Claude Tag Bundle, the set of instructions and access attached to Slack channels or workspaces. When several describe an organization, the first one determines the response. A restricted compliance configuration, such as zero data retention, ranks first, ahead of a customer-managed encryption key (CMEK) and of data stored outside the US. His additions therefore get `403` `compliance_configuration_restricted`, and they would get the same response if the second restriction were CMEK. The handler should match that code and direct the user to the Anthropic account team.